Priya manages a bicycle shop. One formula in her sales spreadsheet returns an error, a former employee wrote another that nobody understands, and the owner wants a monthly dashboard that looks presentable.

All three jobs fall under the everyday tasks in the listing for Autosheet, a Claude marketplace plugin that runs a spreadsheet agent directly in Google Sheets. Autosheet can create, fix and explain formulas, which covers both the broken one and the mysterious one. It can build charts, pivot tables, analyses, reports and dashboards, which covers the owner's request. It can also format and style cells, ranges and entire sheets.

Priya gives Claude the Google Sheets URL and a plain-language prompt, for example, "Fix the error in the totals column, explain the commission formula, and build a monthly sales dashboard." Autosheet's agent inspects the spreadsheet, plans the steps, does the work and reports back.